More than an hour can pass while a single response of 300,000 tokens is written, and a Message Batch has a processing window of 24 hours. Developers weigh those two durations against each other when planning batches that use extended output, the Message Batches API beta enabled with `output-300k-2026-03-24`. These long responses are charged at standard batch pricing.